**I've got a scheduled task that runs in the cloud every week. I remember a sentence from one run, but search won't surface it. Our company uses Claude Enterprise with its own encryption key. How do I find it?**

Search by the title instead of the sentence. In a Claude Enterprise organization with a customer-managed encryption key (CMEK), Cowork sessions in the cloud aren't indexed, and cloud runs of scheduled tasks fall into that group. Because nothing inside those sessions is in the index, search can match their titles and nothing more. A phrase that appears only in the body of a run won't produce a hit, while words from its title can.